A Claude for Work plan (Team or Enterprise) leaves it to the organization to determine which Claude services and features a member can access in their Claude for Work plan account. The organization may choose to limit certain functionality. A member's account therefore offers the services and features that the organization has allowed, and these may be fewer than the full set.